**An API-created environment still needs a Console visit**

Creating a self-hosted environment by API leaves one step that only the Claude Console can do. On the Claude API, the worker that runs Claude Managed Agents (beta) tool calls on your host must authenticate to its queue, and the credential for that comes from the environment's **Generate environment key** button. Through a cloud platform the Console credential is not valid, and platform credentials take its place. The credential is the environment key, set on the worker host with the environment ID:

```bash
export ANTHROPIC_ENVIRONMENT_ID="env_..."
export ANTHROPIC_ENVIRONMENT_KEY="sk-ant-oat01-..."
```